**How NBIM rolled out Claude to its whole staff**

Norwegian Bank Investment Management (NBIM), manager of Norway's sovereign wealth fund, built a multi-layered AI strategy centered on organizational change management and technical integration. Anthropic's financial services guide to building autonomous AI agents records the following parts of that rollout. They are numbered for reference, not as a dated sequence.

1. **Access for everyone.** Claude for Enterprise went to all 700 employees, on laptops, phones and tablets.
2. **Connections to internal data.** NBIM built custom integrations with MCP, the Model Context Protocol, that linked Claude to its internal data sources. Its Snowflake data warehouse was one of them.
3. **Required training.** Every member of staff had to complete mandatory 30-minute training modules, which NBIM developed with Anthropic.
4. **Volunteers in the departments.** An AI ambassador network of 20 volunteers drove adoption across departments.
5. **Practice and sharing.** Under a "learning by doing" approach, employees were encouraged to create projects and to share best practices.
6. **Rules for sensitive data.** NBIM established clear principles on data confidentiality levels and security assessments, so that AI tools could be used safely with sensitive financial data.
7. **Attention from the top.** Leadership regularly asked employees "How have you used AI today?" in order to drive cultural adoption. The guide says that CEO engagement proved critical.